Developers who want to see an example of prompt caching done well can look to a recorded session from Anthropic's Code with Claude event. Its description says that live demos are used to show what "great prompt caching" looks like, within a session whose stated aims include cutting cost. On claude.com it is listed under the title "Getting more out of the Claude Platform".